**I'm streaming Claude's replies straight onto the page in my support chat. Once the text is displayed, I'm done, right?**

One step is still missing. Streaming delivers the answer in chunks of text that your front end displays as they arrive, but a Claude support chatbot should also have a mechanism that saves the full response. The reason is that customers move around: someone may ask about their policy, navigate to another page, and then come back to the chat. With the complete response saved, that customer can still view the answer on return. Treat saving as part of the streaming implementation, along with using the Anthropic Streaming API, handling incoming chunks, and displaying each one as it arrives.